The "Inventory" tab in Organization settings > Plugins & skills lists the skills and plugins a Claude Team or Enterprise organization governs, and it is where a plugin is removed from a manual marketplace, meaning one whose plugins are uploaded as ZIP files rather than synced from a repository. To remove the plugin, delete it from the marketplace under that tab.